Fallback credit's supported-model list has ten entries. From the Fable line come `claude-fable-5-2`, `claude-fable-5-1` and `claude-fable-5`; from Mythos, `claude-mythos-5-2` and `claude-mythos-5-1`; from Opus, `claude-opus-5-6`, `claude-opus-5-5` and `claude-opus-5`; and from Sonnet, `claude-sonnet-5-6` and `claude-sonnet-5-5`. The feature itself is a Claude Messages API beta (`fallback-credit-2026-07-01`) in which a refusal returns a token that reduces the bill for retrying the request on a different model.